One install command prepares a Python environment for both of the Amazon Bedrock endpoints that the Anthropic Python SDK supports:

```bash
pip install "anthropic[bedrock]"
```

What differs between the endpoints is the class you import. Code that calls Claude on `bedrock-runtime` through the `InvokeModel` API uses `AnthropicBedrock`. Code that calls Claude on `bedrock-mantle` uses `AnthropicBedrockMantle`.

```python
from anthropic import AnthropicBedrock  # bedrock-runtime, InvokeModel API
from anthropic import AnthropicBedrockMantle  # bedrock-mantle
```